**What happens with a wide detail table in a /build-dashboard page, and how are its headers and rows styled?**

A wide table scrolls sideways inside its card, because the `/build-dashboard` skill in Anthropic's Data Analyst plugin wraps it in a `.table-section` with `overflow-x: auto`. The `.data-table` itself fills the width with collapsed borders. Header cells are uppercase, stay on one line and cannot be text-selected. Hovering over a header cell or a body row gives it a #f8f9fa background.

```css
.table-section { overflow-x: auto; }

.data-table {
    width: 100%;
    border-collapse: collapse;
}

.data-table thead th {
    text-transform: uppercase;
    white-space: nowrap;
    user-select: none;
}

.data-table thead th:hover { background: #f8f9fa; }
.data-table tbody tr:hover { background: #f8f9fa; }
```